A developer used to Amazon Bedrock might expect to name a Claude model with an ARN or to start the identifier with `anthropic.`. Neither form exists on Claude Platform on AWS. Code that moves there from the first-party Claude API keeps its `model` values unchanged, because the two share one set of model IDs, such as `claude-opus-5-6` for Claude Opus 5.6.